**"Think step by step" in a proposed prompt edit**

That line sounds sensible, yet it carries no operational content, so it is struck from a proposed change before the `/claude-api hillclimb` loop applies the change to a Claude-powered app. "Be careful" goes the same way, as do platitudes and sentences that restate default behavior. Filler enters one plausible sentence at a time, which makes a single cleanup insufficient. Every round therefore repeats this trimming, called the de-fluff pass.